**Q: We already push per-user config to the Claude Office add-ins through Entra. Can I put all the OTLP settings in the token claims, bearer token included?**

Partly. In a direct-provider Claude for M365 deployment (Excel, PowerPoint, Word, Outlook), the OpenTelemetry collector keys `otlp_endpoint`, `otlp_headers`, and `otlp_resource_attributes` can be delivered as ID token claims under two conditions: `entra_sso=1` is set, and the add-in signs in through your own Entra app registration.

Leave `otlp_headers` out of the claims when it holds a credential, because other users can likely read extension attributes. Deliver it through a bootstrap endpoint instead, in the JSON body that the endpoint returns:

```json
{
  "otlp_endpoint": "https://otel-collector.example.com",
  "otlp_headers": "Authorization=Bearer <token>"
}
```